**From someone reading an unfamiliar codebase:** I found `.openTelemetry(false)` on one Anthropic client and `.openTelemetry(someOptions)` on another. Same method, different argument types. Is one of them a mistake?

**Answer:** Both are valid. In the Anthropic Java SDK, `openTelemetry(...)` on `AnthropicOkHttpClient.builder()` takes either form. A built `OpenTelemetryOptions` object configures OpenTelemetry tracing for that client. The value `false` disables tracing for that client.

```java
// Configured
var client = AnthropicOkHttpClient.builder()
    .fromEnv()
    .openTelemetry(OpenTelemetryOptions.fromEnv().toBuilder()
        .tracerProvider(tracerProvider)
        .build())
    .build();

// Disabled
var quietClient = AnthropicOkHttpClient.builder().fromEnv().openTelemetry(false).build();
```

Since the setting lives on the client builder, the two clients in your codebase can sit in one application with different tracing behavior.